# Worked example: two agents, one environment in Claude Managed Agents

A small team wants two agents. One summarizes open Linear issues on a schedule, and the other builds spreadsheets when a person asks. The team uses Claude Managed Agents, where a developer supplies an agent config and an environment config and Anthropic runs the agent loop.

**Agent configs.** The agents do different jobs, so each gets its own config with its own tools, skills, model and system prompt. The summarizer uses the Linear MCP server. The spreadsheet agent uses the prebuilt `xlsx` skill. Agent configs are reusable and versioned, so each is defined once and used for many runs.

**Environment config.** Both agents can work in the same kind of sandbox, so the team writes a single environment config. Environment configs define the sandbox and are reusable across agents.

**Credentials.** Choosing the Linear MCP server implies a Linear API token. The team notes this during design and carries on without it, because credentials bind only at session setup, in `sessions.create()`.

**Sessions.** Every run is a session. If the summarizer runs five times in a week and the spreadsheet agent runs twice, the counts are:

| Item | Count |
|---|---|
| Agent configs | 2 |
| Environment configs | 1 |
| Sessions | 7 |

Sharing an environment config does not mean sharing a container, because a sandboxed container is provisioned per session and that session's tools execute inside it. Had the team chosen a `self_hosted` environment, the tools would have run on the team's own worker.